`update`, `versions->list` and `archive`, all reached through `$client->beta->agents` in the PHP SDK (1.0.0+), are lifecycle calls for an existing Claude Managed Agents agent. They share one convention: the agent ID is the first argument and is passed positionally, with no parameter name. Further arguments to `update`, such as `version:` and `system:`, are named.

```php
$client->beta->agents->update(
    $agent->id,
    version: $agent->version,
    system: 'You are a helpful coding agent. Always write tests.',
);
$client->beta->agents->versions->list($agent->id);
$client->beta->agents->archive($agent->id);
```